Aisha graduated in May and has a licensing exam ahead of her. Her roommate Ben is a third-year student still taking classes. Both install the same study tool and wonder whether it will treat them alike.

It won't, because the law-student plugin's setup interview (`/law-student:cold-start-interview`, in Anthropic's claude-for-legal repository) asks each user to pick a role:

1. Law student: 1L, 2L, 3L or LLM, currently enrolled.
2. Recent grad studying for the bar.
3. Someone else, learning legal material for a non-academic reason such as self-study, a career change or adjacent-field work.

The choice feeds every skill's framing. Aisha picks the second option, and bar prep jumps straight into drilling. Ben picks the first, and students get study planning first. The honor-code reminder also depends on role: the skill has Claude give it to students and recent graduates.